A consultant serves both one-server shops and clients with dozens of services. His Claude Code setup command asks everyone about service meshes, which wastes the small shops' time.

The "Conditional Question Flow" pattern (Pattern 3) in the command-development skill's interactive-commands reference (plugin-dev plugin, anthropics/claude-plugins-official) asks one question first through the AskUserQuestion tool and branches on the answer:

```markdown
Question: "How complex is your deployment?"
Header: "Complexity"
Options:
  - Simple (Single server, straightforward)
  - Standard (Multiple servers, load balancing)
  - Complex (Microservices, orchestration)
```

"Simple" gets no additional questions and a minimal configuration. "Standard" leads to questions on load balancing strategy and scaling policy. "Complex" leads to questions on orchestration platform (Kubernetes, Docker Swarm), service mesh (Istio, Linkerd, None), monitoring (Prometheus, Datadog, CloudWatch) and logging aggregation. The command then generates configuration appropriate for the selected complexity level.